Every photo a gardener sends to a plant-diagnosis app triggers one function. In the Go developer's first draft, that function sets up the whole hosted assistant from nothing and then puts it to work.

On Claude Managed Agents (beta), where Anthropic hosts stateful agents and executes their tools, that draft breaks a mandatory flow:

```text
Agent (once) → Session (every run)
```

An agent is the persistent config that holds `model`, `system` and `tools`. It gets created a single time and is referenced by ID afterward. A session is the part that is created for every run.

The function should be split in two. A setup step creates the diagnosis agent and keeps its ID. The photo handler then starts only a session, referring to that ID. Running `/claude-api managed-agents-onboard` in Claude Code covers this flow and emits runnable Go code.